# Questions and answers: checks to run on the computer hosting Claude Code Remote Control

Remote Control lets a phone or browser continue a Claude Code session that runs on your own computer. These common problems are all resolved on that computer.

**I authenticated with `claude setup-token`. Why does Remote Control ask for a "full-scope login token"?**
Long-lived tokens can't open Remote Control sessions, whether they come from `claude setup-token` or the `CLAUDE_CODE_OAUTH_TOKEN` environment variable. The error reads "Remote Control requires a full-scope login token". Remove `CLAUDE_CODE_OAUTH_TOKEN` from your shell environment or your settings file's `env` block, sign in with `claude auth login`, and restart Claude Code.

**Claude Code says Remote Control isn't enabled for my account. Can I see exactly what failed?**
Yes. `claude doctor` shows which of the individual eligibility checks failed.

**My notes mention "Remote Control is not yet enabled for your account". Is that the same error?**
That was how "Remote Control isn't enabled for this account" was worded in Claude Code versions before v2.1.239.

**claude.ai/code shows "Can't reach", and my interactive session's terminal shows `Remote Control disconnected`. What now?**
Read the reason given on that terminal line and follow the reconnect steps that match it.

**claude.ai/code shows "Remote Control disconnected", and Claude Code is no longer running on my computer. What now?**
Launch Claude Code again and bring the session back. The web and mobile interfaces are only a window into the local session, so the computer has to stay on and the `claude` process has to keep running.